**Minutes, tens of minutes or hours: scan duration in Claude Security CI**

Minutes to hours is the range to plan for when an entire repository is checked for security flaws, with the repository's size and the chosen model deciding where a run falls. Checking the changes of one pull request is bounded more tightly, at minutes to tens of minutes, and depends on how large that pull request is. The first range belongs to the scheduled scan and the second to the pull request review of the GitHub Action for the Claude Security plugin for Claude Code.